**Q: Our district uses Illustrative Mathematics, and I'm always translating generic plans into our language. How would Anthropic's `k12-lesson-differentiation` skill even know I teach IM?**

The skill's math reference, in Anthropic's k12-teacher-skills repository, tells Claude to check for Illustrative Mathematics (IM) before anything else. It lists signals to look for anywhere in the conversation. One is an explicit name: "IM", "Illustrative Mathematics" or "IM 360". Another is IM terminology, such as MLRs, cool-down, "Stronger and Clearer Each Time", the launch-explore-discuss structure, or IM unit or lesson references. An uploaded IM teacher guide also counts. If IM use is confirmed, Claude is instructed to treat the lesson as IM-confirmed throughout and to use IM discourse language and structures in the teacher plan.